Replacing an outgoing chatbot at the online car retailer Carvana took one instruction and a week or two of going through that bot's output, with the team's switch following soon after. The instruction came from one of the Pathfinders, the company's internal testing group, and it asked the successor to watch all of the old chatbot's answers and pick up everything needed to replace it. According to Anthropic's Carvana case study, the successor that did this work was Claude Tag, an AI agent in Slack.